**We got approved for the WAG beta. Can I now point it at any MCP server I like?**

Approval covers only your organization's side. Workload authorization grants (WAG), the Claude Managed Agents beta that lets an agent call an MCP server under its own identity, have two more requirements here.

First, the MCP server must support WAG. For a third-party server, confirm this in that server's documentation. If you operate the server yourself, you're the one who sets it up to accept workload authorization grants.

Second, you need an agent that uses the server, meaning the server is declared among that agent's MCP servers. The `mcp_server_url` in your `wag` credential is the same `https` URL you declared on the agent.